**Send the beta first, drop the field later**

To redeem fallback credit after Claude Sonnet 5.5 refuses a request that used its exclusive thinking type, two conditions must hold. The refused request must have sent `server-side-fallback-2026-07-01`, and your retry must omit `thinking` altogether. Replacing the type with one the fallback model accepts is also a valid retry, but the credit token doesn't survive it. The setting that forces this choice is `thinking: {"type": "between_tools"}`, which no other model accepts.